**Claude Models on Google Cloud, Anthropic managed. Which usage and cost reports do I actually get?**

You get both endpoints of the beta Usage and Cost Analytics API and one of the two legacy Admin API reports.

Send analytics requests to the platform's organization-level base URL. Each endpoint has its own permission:

| Endpoint | Permission |
| --- | --- |
| `/v1/organizations/analytics/usage` | `usageAnalytics.list` |
| `/v1/organizations/analytics/cost` | `costAnalytics.list` |

On the legacy side, `GET /v1/organizations/usage_report/messages` is offered, but the legacy cost report (`GET /v1/organizations/cost_report`) doesn't exist on Claude Models on Google Cloud (Anthropic managed). Any dollar figure you want therefore has to come from `/v1/organizations/analytics/cost`. These calls use Google Cloud credentials, since Admin API keys don't work on this platform.